A design system, as Anthropic uses the term for Design and Slides in Claude Desktop on third-party (3P), is a folder of a brand's colors, type, logos, and rules. Design and Slides are the features for making designs and slide decks with Claude. Claude can be given such a folder so that the designs and decks follow the brand.